# "Approve again" or "link again"? A guide for Linked billing

When you alter an OAuth app that customers already use for Linked billing, the beta Claude API feature that bills their own Claude organization, some customers have to act. Two similar-sounding procedures exist.

**Approve again** repeats the approval from the customer's first link. The customer keeps their existing user profile, and you don't unlink them beforehand.

**Link again** is its own procedure. The "Link a customer again" guide covers each of its cases.

The situation determines which one you need.

*You want refresh tokens for a linked customer.* Approving again is enough. Turn on **Offline access** on the **Permissions** tab, request `billing:attribution offline_access` in the new approval, and save the new connection ID from the code exchange in place of the old one.

*You changed the operator service account,* the account that bills linked customers. Make the back end authenticate as the new account, and check that this account is a member of the app's default workspace. Customers whose tokens you use then link again. Those billed only as the operator service account have nothing to do.

*You archived the default workspace too soon.* This is the workspace in which requests with customers' own access tokens run. Choose a new default workspace first. After that, the customer base splits in two: anyone who had a refresh token links again, and anyone who had none approves again.

| Situation | Action |
| --- | --- |
| Adding `offline_access` | Approve again |
| Operator changed, customer's tokens in use | Link again |
| Early workspace archive, had refresh token | Link again |
| Early workspace archive, no refresh token | Approve again |